**Why a member can use a model the organization turned off**

With the model router turned on, a member can reach some models in Chat and Cowork at any effort level, despite an organization-wide setting that disables those models or caps their effort. Comparable exceptions can exist in other products and features. Custom roles, offers the organization redeemed, and efficient mode and the model router in unified Chat and Cowork all shape a member's actual access. For that reason, the `model_access` setting that the Compliance API returns from GET `/v1/compliance/organizations/{organization_id}/settings` should be read as the organization-wide setting only.